# Decision Guide: Video, Network and Report Failures in the Zoom Probe SDK

"Probe SDK Common Issues" is the troubleshooting guide that the Zoom plugin ships in Anthropic's knowledge-work-plugins repository (under partner-built). It covers six problems. Three are denied permissions or missing streams, undetected media devices, and residual resource usage after diagnostics. The questions below sort out the other three: video that fails to render, a network diagnostic that never completes, and mismatched report fields.

**Does `diagnoseVideo` return an error or leave its target blank?**
Confirm that the renderer option key and the target both match the renderer you selected. The target is the object the video is rendered into, and it differs by renderer:

| Renderer | Target |
|---|---|
| `video-tag` | HTMLVideoElement |
| WebGL | canvas or offscreen canvas |
| WebGL2 | canvas or offscreen canvas |
| WebGPU | canvas or offscreen canvas |

**Has `startToDiagnose` failed to return its final report in the expected duration?**
This is the network diagnostic problem. Look first at whether `probeDuration` and `connectTimeout` hold reasonable values. Then verify that the domain can be reached, along with the JS/WASM URLs, which are optional. Browser or network policies can also block the probing paths, so rule that out.

**Did the final report arrive, but your code finds undefined fields while parsing it?**
The guide treats this as a field mismatch in app code. It advises one compatibility adapter for `basicInfo` versus `basicInfoEntries` and another for `supportedFeatures` versus `featureEntries`. It also advises pinning the SDK version and aligning the parser tests to the version you pinned.